A standard Scrapy project that the user can run independently is the end result described in the listing of one Claude Code plugin. To get there, extractable fields are discovered automatically on the target website, and web-poet page objects (the extraction code) are generated with pytest test suites to accompany them. All of these pieces are then wired into the project. The listing belongs to Zyte Web Data, found on the Claude plugin marketplace.